On a newly issued work machine, a developer asks Claude to rewrite a payroll module in Java and is told to install tools before any plan appears. That follows Step 0 of the `modernize-transform` command in the Code Modernization plugin, which makes a working toolchain for the target stack a requirement. The runtime, package manager and test framework must respond. The checks listed are `java -version` and `mvn -v`, `node -v` and `npm -v`, or `python3 -V` and `pytest --version`.

If they do not respond, Claude is told to stop and say what to install. The reason given is that "a plan gate now would only defer the failure an hour": approving a plan is pointless when the code could not be built. Claude also points the developer to:

```
/code-modernization:modernize-preflight $system $target_stack
```